Custom skills are the skills you author yourself for Claude Managed Agents (beta). Each one is a directory with a `SKILL.md` file inside, along with whatever supporting files it needs. The upload to your workspace can be a zip archive or the individual files. Creation returns a `skill_*` ID, which is the reference used to attach the skill to an agent. Agents on Amazon Bedrock take skills from folders instead, without the Skills API.